For tasks that take place on webpages in your own browser environment, Claude Platform offers navigation, reading and interaction through the browser use tool. Tasks on a desktop environment, needing screenshots, a mouse and a keyboard, belong to the computer use tool. To link one of these tools to a browser or desktop that you provide, the Python and TypeScript SDKs include classes known as the browser and computer use SDK toolsets.